Is a default `temperature` safe to leave in a request to Claude Haiku 5.5? Not on API version `2026-10-21`, where any value of `temperature`, `top_p` or `top_k` returns a 400. On other versions the 400 covers non-default `temperature` or `top_p` and every `top_k`. Claude Haiku 5.5 also refuses assistant prefill and thinking with `budget_tokens`. The model that permits those two on all Claude API versions, and permits sampling parameters on `2023-06-01` alone, is Claude Haiku 4.5.